**Q: We run Claude for Government with Chat on and Cowork off, and we never picked anything for Claude Desktop home. A coworker says the new home screen will switch Cowork on for everyone. True?**

No, Cowork stays off for those members. Claude for Government release 2026.10.21.1 announced a change for members who have **Chat in Claude Desktop** on, **Cowork in Claude Desktop** off, and no **Claude Desktop home** chosen. From November 9, 2026 (UTC), those members may be asked to relaunch Claude Desktop and then see the new home screen, still without Cowork. The announced change applied to members who meet all three of those conditions.